**inventory-planner: the two sales velocities**

The inventory-planner skill in Anthropic's Small Business plugin computes two velocities for every item. The 7-day velocity is units per day over the last week, and it catches what is happening now. The 28-day velocity is units per day over four weeks, and it serves as the stable baseline. The skill treats disagreement between the two as information. An item selling three times its 28-day rate this week is either trending or had one bulk order, and those two situations need different responses.